# Support thread: a research assistant on Claude Sonnet 5 doesn't match what its developer read

**Developer:** My Claude API app runs `claude-sonnet-5` with web search, streaming, a JSON schema for the answer, and one tool marked `strict: true`. I built my client from Anthropic's Streaming structured outputs page. Is that the right reference?

**Support:** It isn't for your model. That page describes only models later than Claude 5.5, and so does the Streaming strict tool calls section of Strict tool use. Claude Sonnet 5 falls among the earlier models, along with Claude Mythos Preview, Claude Haiku 5.5 and Claude Fable 5.2. On these models, structured outputs stream in smaller pieces than on later ones.

**Developer:** The general Streaming messages page also mentions strict tool inputs. Can I rely on that?

**Support:** Those particular notes are about later models as well. The same goes for the strict tool input notes in Fine-grained tool streaming. Neither set describes Claude Sonnet 5.

**Developer:** And the note in Structured outputs about citations with web search?

**Support:** Set it aside too. Its scope is models later than Claude 5.5, which excludes Claude Mythos Preview and every model with a version number of 5.5 or lower.

**Developer:** I use server-side fallback with `fallbacks: "default"`. Could a fallback put my request on a later model, where all of this would apply?

**Support:** That setting won't do it. With a schema in the request, fallback reaches a model later than Claude 5.5 only when a `fallbacks` entry names that model. Naming it in `model` is the other way to move there.